# The Analytics API in Claude for Government

An organization on Claude for Government can read its consumption on the Analytics page, or pull it into its own tools with the Analytics API. This read-only HTTP API, now in beta, draws on the same metering as the page. It reports token usage and estimated cost, broken down by day, hour, member, product, or model, and it serves organization owners and the teams that need these numbers in their own systems.

The API deals in measurements. When the figures are split by member, each member comes with a name and an email address, but conversation content, files, and whatever users type into Claude are never in a response.

Two paths carry the data, and both take GET requests:

| Path | Returns |
| - | - |
| `/gateway-api/v1/organizations/analytics/usage` | Token usage |
| `/gateway-api/v1/organizations/analytics/cost` | Estimated cost |

They sit on the Claude for Government host, meaning the domain name in the address of the organization admin portal. The portal shows the full address and a sample curl command under **Settings > Admin API keys**, in **Calling the Analytics API**.

Cost needs care with units. A row from the cost path holds a `cost` object with `currency`, `amount`, `list_amount`, and `requests`, and `amount` is a string in US cents. The value `"288.678000"` is therefore about $2.89. It is an estimate and not an invoice.

Access is bounded by the key. An admin API key made in an organization's admin portal sees that organization alone, so an agency with three organizations creates three keys. For a view across organizations, a tenant administrator can create a tenant usage key, which is limited to whole UTC days and has no member detail.